Every morning a restaurant group's Java backend uploads the day's specials sheet so that Claude can answer staff questions about it. Tomorrow brings a new sheet, so the developer wants today's to last just one day.

With the Claude Files API, the lifetime is set on the upload itself. In the Anthropic Java SDK, 2.56.0 or later and with no beta header, she adds `expiresInSeconds` to the builder and passes a long value, marked by the `L` suffix:

```java
FileMetadata temporary = client.files().upload(
    FileUploadParams.builder()
        .file(Paths.get("/path/to/doc.pdf"))
        .expiresInSeconds(86400L)
        .build());
System.out.println(temporary.id() + " " + temporary.expiresAt());
```

The value `86400L` is one day in seconds, counted from the upload, and it lies within the allowed range of 3,600 to 7,776,000. The last line prints the file's ID together with `expiresAt()`, an `Optional` holding the expiry.